Looking only at the surrounding function is an unreliable way to sort sync from async raw-response code during an upgrade to the `anthropic` Python SDK 1.x. Body reads on a `.with_raw_response` result are coroutines for async clients and ordinary methods for sync ones, so the sorting has to follow the client. Trace the value back to its request and check either of two things: whether that request is awaited, or whether the client is `AsyncAnthropic` or another `Async*` platform client.